A results table in which all variants of a Claude API application land near 0% can look like proof that the task is out of reach. More often, the case itself is broken or the grader that scores it is faulty. Running the reference answer through the grader is a useful spot check, since each case should ship with at least one gold answer that passes. Reading near-zero scores as a probable defect is part of the difficulty headroom check in Claude Platform's eval health checklist.